A freelance web developer juggles several coding sessions with Claude Code in a week. Partway through each one she thinks of things she wants to write down for herself, such as a bug to revisit or a question for her client, and she would like a place for those jottings that belongs to the session she is working in.

Session Notes fits this need. It is a plugin listed on the Claude marketplace, and it gives every Claude Code session its own private notepad. The notepad is per session, so the thoughts from one piece of work are kept with that session. The plugin's command is:

```
/notes
```

To get it, she goes to the Session Notes page on the Claude marketplace and uses the "Add to Claude" link. After that, `/notes` is how she reaches the notepad in a session.